**Q: I'm new to teaching and heard that the professor leading Syracuse's AI push had a practice exam that barely helped at first. What went wrong with it?**

The format was the problem. Jeff Rubin, Syracuse University's Chief Digital Officer, began in his own classroom once students and faculty had Claude licenses. According to Anthropic's case study, his first practice exam used multiple-choice questions, and the students who used it scored only marginally above average.

Rubin took the result to experts at Syracuse's School of Education. They told him that multiple choice wasn't testing recall: students were clicking through the answers without engaging with the material. That feedback led him to redesign the assessment so that students type their own answers and Claude grades them.